**Reading an expansion plan from top to bottom**

Step 6 of the international-expansion skill, part of the employment-legal plugin in Anthropic's claude-for-legal repository, produces a markdown plan for hiring in a new country. A reader meets its parts in this order.

**First, the heading.** After the work-product header comes the title "International Expansion: [Country] — [Date]", followed by the first hire target, the 12-month headcount, the roles and the path of the tracker file.

**Second, "EOR vs. Entity".** This part carries the Step 2 framing of employer of record (EOR) against entity: a table, a permanent establishment (PE) risk flag if one applies, and questions for the CFO and tax.

**Third, "Who needs to be looped in — and what to ask them".** Tax counsel, Finance / Payroll and HR / Total Rewards each get their Step 3 questions. Outside counsel gets the full Step 4 briefing request.

**Fourth, the open items.** A table lists each one by number, item, owner and status.

**Last, the next command.** The plan closes by telling the user to update status as items close:

```
/employment-legal:expansion-update [country]
```

The output also carries a jurisdiction assumption notice. The plan frames only the single country named at intake, and the briefing must be re-run if the plan is later adapted for another one. The skill's reason is that local employment law, tax rules, employee-representation obligations and data-protection requirements vary materially by country, region, industry and headcount, and they change frequently.